**`ClaudeSDKClient` and `query()` in the Claude Agent SDK**

`ClaudeSDKClient` suits conversations and `query()` suits one-shot calls in the Python Claude Agent SDK. The Claude Cookbook vulnerability detection agent of April 22, 2026 uses both. Its threat model is built in a bootstrap turn followed by an interview, and the interview needs the bootstrap turn in context, so that stage is a `ClaudeSDKClient` session. Find, triage and report don't depend on each other's tool transcripts, which makes stateless `query()` calls the simpler choice for them.

```python
from claude_agent_sdk import ClaudeAgentOptions, ClaudeSDKClient, query
```